**What a span records for an image block**

When a message includes an `image` block, an OpenTelemetry span from the Claude API or the Anthropic SDK records only that a block of that type was there. The message part has a name and no further fields. The same treatment goes to every Anthropic content block without a mapping to a GenAI conventions part: the prefix `anthropic_` is added to the block's `type`, which for an image gives `anthropic_image`.